# Decision guide: larger or smaller skill scanning limits?

In Claude Desktop on third-party (3P), skill scanning sends the text of users' skills and uploaded plugins to a Claude model on your inference provider, at your organization's expense. Your model configuration decides whether skills may reach 1 MB of text or stay within 100 KB per text file and 400 KB overall.

**Weigh the cost.** Every save triggers a new scan, and scanning a 1 MB skill or plugin once can consume several hundred thousand input tokens. From version 20.12914.0, a longer plugin is scanned in parts, each needing at least one request.

**To get the larger limit,** the model list needs a model that allows larger skills, under an ID that providers use, for example `claude-opus-5-5` or `us.anthropic.claude-sonnet-5-5`. For a gateway alias or an Amazon Bedrock application inference profile ARN, set `behavesAs` on its `inferenceModels` entry to whichever of `claude-opus-5-6`, `claude-opus-5-5`, `claude-sonnet-5-6`, or `claude-sonnet-5-5` matches. Sessions on that ID change behavior too. `anthropicFamilyTier` leaves the limits alone.

**To keep the smaller limits,** for instance when your provider rejects requests over 200K tokens, choose by setup:

| Setup | Action |
| - | - |
| Models listed in `inferenceModels` | Set `supports1m` to `false` on every Claude Opus 5.5 and Claude Sonnet 5.5 entry, and on Claude Opus 5.6 and Claude Sonnet 5.6 entries before computers reach 19.56994.0 or later |
| Model discovery | List all offered models in `inferenceModels` first, then do the same |
| Model discovery with a gateway | Alternatively, have its model list return `supports_1m: false` for those four models |

Plugins are then scanned in parts under 400 KB. Sessions and the model picker behave as if `supports1m` weren't set on the entry.